When a style guide has to accompany every editing request that an application sends to Claude, attaching it again each time repeats the same upload. A stored copy and a short identifier avoid the repetition, and the Files API provides both: upload the guide once, then reference its `file_id` in each Messages request. The stored copy is kept until someone deletes it or its configured expiration arrives. It is also not private to the uploader, since any API key with access to the workspace can reach it.